**Scoping a nonprofit's first AI use policy for Claude**

A nonprofit's AI use policy for its Claude Team or Enterprise account shouldn't try to cover every team and scenario in one pass. The first version starts where the need is clearest, which could be one program team, one type of data, or one connector (a link that lets Claude read from another system, such as Google Drive or Slack). It then grows as staff bring new use cases and as Claude changes. Waiting for a comprehensive version is how organizations stall.